**Deterministic detector or adjudicate-time check: a comparison**

In Anthropic's anthropics/healthcare repository, the fraud-detection skill's propose-detectors step yields proposals of two kinds. They differ in form, in the patterns they suit, and in how they take effect.

| | Deterministic detector | Adjudicate-time check |
|---|---|---|
| Form | A `scripts/dNN-*.js` stub | A markdown file |
| Location | `scripts/` | `$CLAUDE_HEALTHCARE_DATA/fraud-detection/checks/` |
| Suited to | A SQL join plus a threshold against a citable reference table | A pattern that needs judgment but recurs enough to codify |

A detector stub goes through a false-positive gate before it is considered worth review. Its entry in `proposed-detectors.md` gives a reviewer the full case: the id (the next free dNN), the scheme name, the SQL predicate, the citation, the exposure formula, the false-positive sweep result, the stub body, and the reason that the 22 existing detectors, D1-D22, miss the pattern.

A check involves no new code. The skill's adjudicate and synthesize prompts read the checks directory, so checks accumulate per payer without code changes.

The second kind also serves as a fallback for the first. A candidate may fail the determinism gate, because it cannot be expressed as a SQL predicate that fires without an LLM, or the citation gate, because it names no public rule or table. If it is nonetheless a real recurring pattern, it is proposed as an adjudicate-time check instead.